A platform engineer at a travel agency is scripting the setup for several agents, and he wants a separate container for each team's service logins that his Python code can create, look up and change.

In the Anthropic Python SDK, that container is a vault, the beta resource under which credentials are nested. He reaches it through `client.beta.vaults`, where `client` is the SDK client:

```python
vault = client.beta.vaults.create(**params)            # POST /v1/vaults
vault = client.beta.vaults.retrieve(vault_id)          # GET /v1/vaults/{vault_id}
vault = client.beta.vaults.update(vault_id, **params)  # POST /v1/vaults/{vault_id}
vaults = client.beta.vaults.list(**params)             # GET /v1/vaults
```

The first three methods each return a `BetaManagedAgentsVault`. The listing call returns `SyncPageCursor[BetaManagedAgentsVault]`. Updating uses POST on the same path that `retrieve` reads with GET, and it takes the vault's ID as its first argument.